**A continuation call errored out halfway. Harmless to just fire it off again?**

It may not be harmless. In Resumable Messages (beta, header `resumption-2026-10-08`), a resuming request is the one that sends a paused response's token back so Claude continues the turn. Retrying a failed one has two possible consequences.

First, the retry can run server tools again, so work that a tool already did during the failed attempt may happen a second time. Second, the Claude API bills each request that it serves, and retries are included in that rule.

Look into why the request failed before you resend it, decide whether a repeated server tool run is acceptable for your application, and count retries against the budget that you set for the turn.